A `refusing to apply` message from `ant apply` is something Claude should explain to the user before trying `--force`, according to the CLAUDE.md of the Sentry autofix quickstart in anthropics/claude-quickstarts. One situation that leads to a refusal is a profile mismatch: applying under a profile other than the recorded one is blocked, so no duplicate resources appear unnoticed. Running `ant auth status` first shows which profile is in use. The organization and workspace being compared are stored in the lockfile `claude-lock.json`.